**Q: How many months as an MCP Maintainer before I can apply for Core Maintainer?**

The Model Context Protocol Contributor Ladder gives no month count for this step. Core Maintainer is reached by invitation, following sustained contribution as a Maintainer. That sets it apart from Member (2-3 months of active participation at minimum) and Maintainer (6 months as a Member at minimum). The role itself is technical leadership for the whole project, where a Maintainer stewards one named area. It comes with administrative rights on all repositories, and its authority relative to the other roles is set out in the project's Governance document.